The worked example in the lead-finder skill's output template, part of Anthropic's Small Business plugin, uses made-up companies to show a finished prospect list. Its third row, Fairmount Commercial, reads "Contact unknown — general office line only". The company stays on the list and the gap is stated openly instead of the row being removed. The template's comment on this row is: "Contact unknown, kept anyway, marked honestly. The owner may already know them."